An engineer at a cruise line copied `C0123456789` from Slack and pasted it as the `id` of a Terraform `import` block for the guest-services channel. It is the wrong kind of identifier for that spot.

The Claude Tag resources in Anthropic's Terraform provider involve two families of IDs.

Slack's own IDs look like `T01ABCD2EFG` for a workspace and `C0123456789` for a channel. They go in a channel resource's `slack` attribute, and Slack's workspace ID also goes in the workspace data source's `find_one_by`.

Claude Tag's IDs start with `slch_` for a channel and `slws_` for a workspace. They go in `import` blocks, and the `slws_` ID is also the workspace resource's `id`. The corrected block reads:

```hcl
import {
  to = anthropic_beta_claude_tag_slack_channel.guest_services
  id = "slch_011CZkZmRt4vNq8sHbYw2KdX"
}
```

The underlying Claude Tag API is in beta and restricted to Claude Enterprise organizations.